At a veterinary clinic-records vendor, an engineer uploads the team's agent skills by hand before each run. One afternoon she edits a skill while a run is in progress and wonders why the agent ignores the change.

Claude Managed Agents (beta, header `managed-agents-2026-04-01`) makes the upload unnecessary. When a session mounts a GitHub repository through a `github_repository` resource, any skills stored in the `.claude/skills` directory at the repository's root load along with the code. She commits the skills there and mounts the repository as usual.

The ignored edit comes down to timing. Skill discovery runs once for each session, and it reads the repository state that was checked out at session start. To use the revised skill, she merges it into the branch being checked out and creates a new session.